**Q: My team is on a Claude Team plan. Is there some way to use Claude directly inside PowerPoint, or is that an Enterprise-only thing?**

You can use it on Team. Claude for PowerPoint is an add-in that puts Claude inside PowerPoint, so it becomes part of the way you already work on presentations. The add-in is generally available, and four plans include it: Pro, Max, Team, and Enterprise. An individual Pro or Max subscriber can therefore use it just as a company on Enterprise can. In Microsoft AppSource, the listing to look for is called "Claude for Microsoft 365".